Localizing a large app takes one agent thousands of strings and many turns. Its context gets compacted at a token threshold just as a slow screenshot-rendering job is still unfinished, and the developer must decide what the next request looks like.

The agent runs async tools on a Messages API message thread (beta, header `message-threads-2026-08-12`) and sends the `compact_20260112` edit, in the one form of threshold compaction allowed on a thread. When a call is still running at a `compaction` block, step off the thread:

- Send the full conversation without `thread`.
- Keep sending the `compact_20260112` edit.
- Keep the messages that come before the block, and pass the block back after them.

Continue without `thread` until a later `compaction` block has a summary and no call is running at it.